Forgetting the beta header is enough to make a preserved-thinking test fail on the Claude Messages API. Take this fragment, sent without `anthropic-beta: thinking-binding-controls-2026-08-01`:

```json
{"thinking": {"type": "adaptive", "block_binding": {"prefix_mismatch_behavior": "error"}}}
```

A 400 comes back, and a developer may read it as the API rejecting an edited history. That reading is unsupported, because this 400 does not mean the replayed `thinking` blocks were checked against the conversation. The missing header can be recognized today by the end of the message: `block_binding: Extra inputs are not permitted`.